# Design note: a leaner dependency list for an aiohttp-based service on `anthropic` Python SDK 1.x

**Context.** An async Python service calls the Claude API through the `anthropic` SDK and uses `DefaultAioHttpClient()`, the SDK's aiohttp-backed HTTP client. On 0.x its requirements pinned `httpx-aiohttp` purely so that this client worked, and one module imported `httpx` only to build a timeout object. The service also has data models written for Pydantic v1.

**Decision 1: delete the `httpx-aiohttp` pin.** In SDK 1.x the aiohttp transport is part of the SDK itself, and the `aiohttp` extra pulls in only `aiohttp`. This removal applies when the pin served `DefaultAioHttpClient()` and nothing else.

**Decision 2: keep the extra as written.** The package extras `anthropic[aiohttp]`, `anthropic[bedrock]` and `anthropic[vertex]` are unchanged between 0.x and 1.x, so only the version specifier moves:

```text
anthropic[aiohttp]>=1,<2
```

**Decision 3: use the SDK's re-exports.** SDK 1.x is built on `httpx2`, the maintained fork of `httpx`. The names `anthropic.Timeout`, `anthropic.DefaultHttpxClient`, `anthropic.DefaultAsyncHttpxClient` and `anthropic.DefaultAioHttpClient` are unchanged and already based on `httpx2`. They are the preferred choice whenever they let a module drop its HTTP library import altogether, as they do for the timeout module:

```python
import anthropic

timeout = anthropic.Timeout(60.0, connect=5.0)
```

The module now imports neither `httpx` nor `httpx2`.

**Decision 4: leave the Pydantic models alone.** Pydantic v1 and v2 both remain supported by SDK 1.x, so a Pydantic migration is not part of this upgrade.